When tmux hides the parent terminal, Claude Code may fail to detect that it was started in a supported IDE's integrated terminal, where it normally connects to the IDE automatically. Forcing a connection attempt in that situation takes the environment variable `CLAUDE_CODE_AUTO_CONNECT_IDE` set to `true`. The opposite value, `false`, blocks the automatic connection. If the `autoConnectIde` global config setting says something different, the variable wins.

```bash
export CLAUDE_CODE_AUTO_CONNECT_IDE=true
claude
```